**Three ways to detach video in the Zoom Video SDK for Web, compared**

`stream.detachVideo()` is the counterpart of `stream.attachVideo()`, which produces the video element for a user. The video-rendering guide in the partner-built Zoom plugin for Claude shows it used in three ways.

| Form | Call | Notes |
|---|---|---|
| By user | `await stream.detachVideo(userId)` | Returns a single element or an array |
| By user and element | `await stream.detachVideo(userId, specificElement)` | Detaches from one specific element |
| React cleanup | `stream.detachVideo(userId).catch(console.error)` | Runs only if the video was attached |

**By user.** Since the result has two possible shapes, removal code tests it with `Array.isArray` before calling `.remove()`:

```javascript
const elements = await stream.detachVideo(userId);
if (Array.isArray(elements)) {
  elements.forEach(el => el.remove());
} else {
  elements.remove();
}
```

**By user and element.** A second argument narrows the operation to one element. In the guide, that element is the `video-player` inside a container whose ID is `video-` followed by the user's ID:

```javascript
const specificElement = document.querySelector(`#video-${userId} video-player`);
await stream.detachVideo(userId, specificElement);
```

**React cleanup.** The guide's `VideoTile` component takes `userId`, `stream` and an optional `quality` prop whose default is `VideoQuality.Video_360P`. Its `useEffect` awaits `stream.attachVideo(userId, quality)`, and only while a `mounted` flag is true does it clear the container ref, append the element and record the video as attached. Detaching happens in the function that the effect returns:

```typescript
return () => {
  mounted = false;
  if (isAttached) {
    stream.detachVideo(userId).catch(console.error);
  }
};
```